**Do IG Group staff use Claude for anything besides drafting and data work, like getting feedback on their own thinking?**

They do. Anthropic's case study says IG Group employees treat Claude as a strategic advisor, asking it to critique their work so they can find blind spots. One prompt they use is:

```
If you were my coach, how would you critique this?
```

The case study says this approach proved invaluable when employees prepared executive communications, because it helped them craft messages that resonate with specific stakeholders. It presents this advisory use as a change in how IG Group's teams collaborate, beyond the operational metrics.